**New to Claude Code here. Which files can Claude get at when I first launch it? Everything on my machine?**

The default scope is the folder you launched Claude Code from. Claude has access to the files in that directory, and Claude Code treats it as the session's primary working directory. It keeps that role until the session moves somewhere else, which happens, for example, when you run the `/cd` command or start working in a worktree. So if you open a terminal in your project folder and start Claude Code there, that project folder is the primary working directory. You can also grant access to more directories, for instance with `/add-dir` during a session.